**Anthropic's Evaluation tool for prompts**

Anthropic's Evaluation tool is used to test prompts, and it has two key benefits. It helps identify edge cases where a prompt might falter, and it helps ensure that the prompt performs consistently across different test inputs. Those are the two benefits named in the evaluation output of the Claude Cookbook's Retrieval Augmented Generation guide, which was published on July 2, 2024.